# Troubleshooting: a Claude Tag authorization server shares a host with its API

This entry applies to authorization server connections in Claude Tag's federated agent access, which Claude uses in Slack channels. It covers the case where the token endpoint and the API that Claude calls live on one host.

**The token endpoint's host can't be used in Allowed API hosts.** Check the endpoint's address first. That host is permitted only when the address has its own folder. In `https://auth.example.com/oauth2/token` the folder is `/oauth2`, while `https://auth.example.com/token` has none. The folder alone isn't sufficient, because **Allowed API paths** must be listed too.

**You aren't sure whether Allowed API paths are required.** They are needed only when one of the allowed hosts covers the token endpoint's host. An API on a host that is separate from the token endpoint doesn't need them.

**The path list breaks a rule.** The list takes between 1 and 32 paths. Each one begins with `/`, doesn't end with `/`, and is at most 256 characters long. No path may overlap the token endpoint's folder, so with the endpoint above, `/oauth2` and `/oauth2/token` are ruled out, while `/orders` is separate from it.

**A path prefix didn't open up a new path.** The **Path prefixes** field in the **Edit connection** dialog limits the connection to paths that start with one of the prefixes. It can narrow access, but when **Allowed API paths** are listed, a prefix can't allow anything outside them. If the list contains only `/orders`, a prefix of `/invoices` grants nothing. Also look for asterisks: in a prefix, `*` matches only a literal `*` character.